Collectors using a vinyl record appraisal site can expand a box labeled "How we got this grade". On Claude Opus 5.6 the box opens with nothing in it, and the Java developer suspects a parsing bug in the line that calls `t.thinking()`.

The parsing is fine. On the Claude API, thinking has a display option that governs whether thinking text is returned. Its default is omitted on Fable 5/5.1/5.2, Mythos 5/5.1/5.2, Opus 4.7+ and Sonnet 5+, which leaves the thinking text empty. Receiving the text on those models is opt-in, done in the Java SDK by setting `SUMMARIZED` on the adaptive thinking config:

```java
.thinking(ThinkingConfigAdaptive.builder()
    .display(ThinkingConfigAdaptive.Display.SUMMARIZED)
    .build())
```

The site then fills the box while looping over each `ContentBlock block` in the response:

```java
block.thinking().ifPresent(t -> System.out.println(t.thinking()));
```